A hobbyist running a community garden's plot-booking assistant has a small Kubernetes cluster and no wish to register its OIDC issuer or create a federation rule. She still wants Claude to reach her MCP server through MCP tunnels on Claude Platform (research preview).

The Anthropic MCP tunnel Helm chart has a manual provisioning mode for people who would rather not set up Workload Identity Federation. One setting in `values.yaml` selects it:

```yaml
setup:
  enabled: false
```

Three things change. The chart makes no API calls, its setup component does not run, and the cert-renew CronJob is absent. The work that programmatic access (the recommended path) would automate becomes hers: she creates the tunnel and gets its token in the Claude Console, generates a CA and server certificate, registers the CA in the Console, and supplies the credentials as Secrets. At renewal time she signs a fresh server certificate herself.